**Why the Steps of an `anthropic` 1.x Upgrade Have an Order**

Moving a Python project from `anthropic` SDK 0.x to 1.x involves steps that depend on one another, and taking them out of sequence wastes effort.

**The interpreter comes first.** SDK 1.x supports Python 3.10 and later. A project that still declares a lower floor, such as 3.9, must raise it in order to adopt 1.x.

**Confirmation comes before the pin.** A requirement is only useful if it can be installed, so check that a 1.x release has been published and then use the newest one found. When the check cannot be made, for example on a machine with no network, `>=1,<2` is the fallback, and it should be reported as unverified.

**The pin reaches every root dependency file.** Upgrading code brings the manifests and lockfiles above it into scope: `pyproject.toml`, `requirements*.txt`, `setup.py`/`setup.cfg`, `Pipfile`, `uv.lock` and `poetry.lock`, whichever the project uses.

**Installation comes before type checking.** `pyright` and `mypy` flag nearly all of the required edits, most of which are mechanical, but they do so once 1.x is installed. A run against the old package is not the check you want.

**The inventory has the last word.** Since the checker can miss some edits, compare its output with a searched list of places where the code uses the SDK. Include HTTP-related code in that list: 0.x was built on `httpx`, whereas 1.x uses `httpx2`, a maintained fork, so mocks and tracing instrumentation that patch `httpx` silently stop seeing SDK traffic.